During programmatic tool calling, in which Claude's code invokes your tools from a code execution container, a tool call ends the Claude API response with three things to read. The `stop_reason` is `"tool_use"`. A `container` ID is present. A `tool_use` block names the tool, and its `caller` field identifies the code execution run that made the call. Your client must send back the tool result so the code can finish. The feature requires `code_execution_20260120` or later.